**Q: I saw `numCandidates` set to 150 in the Claude Cookbook's MongoDB RAG pipeline, so I assumed 150 articles come back. The example output is far shorter. What decides the count?**

The `limit` field decides it. In the Python tutorial "How to build a RAG system using Claude and MongoDB" (Claude Cookbook, March 6, 2024), the `$vectorSearch` stage of the MongoDB aggregation pipeline is:

```python
{
    "$vectorSearch": {
        "index": "vector_index",
        "queryVector": query_embedding,
        "path": "embedding",
        "numCandidates": 150,
        "limit": 5,
    }
}
```

`numCandidates` sets how many candidate documents are considered, while `limit` caps the results returned. That is why the example query, "Give me the best tech stock to invest in and tell me why", lists exactly five retrieved articles in its source information.